Developers who want a dedicated alert when a Claude Managed Agents session pauses at its budget can subscribe their HTTPS endpoint to `session.budget_reached`. The broader `session.status_idled` webhook covers budget pauses too, but mixes them with ordinary waits for input. The dedicated type is limited to one event per budget value at most. Deliveries of that single event can still be repeated, so handlers dedupe on the payload's top-level `id`, which stays the same across retries.